Karim opens his company's Claude admin tools to run the usual quarterly usage analysis and finds that his saved starting point is gone. He worries that last quarter's results disappeared with it.

Those results are safe. The starting point was a Smart Reports template, used to start Smart Reports, which are aggregate analyses of the organization's usage. When an organization admin deletes a template, the deletion is permanent, but reports already started from that template are kept. The Compliance API records the event as a `claude_insights_report_template_deleted` activity, which identifies the template by `template_id`, for example "itpl_01HX...".

```
GET /v1/compliance/activities?activity_types[]=claude_insights_report_template_deleted
```

In the results, Karim looks for the matching `template_id` and checks `actor` to learn who removed it. Since the delete is permanent, the team needs an organization admin to save a new template if they want that starting point again.